After a threatening letter about a logo arrives, the head of legal at an apparel company decides to go on the offensive. She wants either to get to court first or to challenge the sender's registration, and she asks whether her drafting tool can write the papers.

The `/ip-legal:cease-desist` skill, part of the ip-legal plugin in Anthropic's claude-for-legal repository, stops at this point. Its triage memo for an incoming cease-and-desist letter lists "Pre-empt (DJ)" as option E and "File to cancel / invalidate" as option F. When either is the outcome, the skill's instruction to Claude is: "escalate to outside counsel per the practice profile's IP litigation row; do not draft." The practice profile is the plugin's configuration, written by its cold-start interview. The apparel company's matter goes to outside counsel according to that row, and Claude produces no filing.